**Q: Can SSH sessions in Claude Desktop on 3P use cloud credentials that live on the server? I'd read that only a Bedrock named profile works.**

That limit applies to versions before 20.12914.0. An SSH remote session in Claude Desktop on third-party (3P) runs the Claude Code engine on another machine, the host. In version 20.12914.0 or later, Claude Code on a Linux or macOS host can sign in with AWS or Google credentials that are kept on that host, and Claude Desktop then passes no credential.

Each user prepares each host once, working in a terminal on that host. The same user account on the host, or a root user, can get credentials kept there.